**`/status` rows and `ANTHROPIC_BASE_URL` in Claude Code 2.1.336**

The `/status` command in Claude Code gained new rows in version 2.1.336 for organizations managed in Anthropic's Enterprise Admin Console. The rows show the AWS profile the organization chose and how its sign-in relates to the user's own `ANTHROPIC_BASE_URL`. The same release changed what some components receive: managed hooks, managed MCP servers and credential helpers no longer get an `ANTHROPIC_BASE_URL` that such an organization sets.